If `fill_form.py` in an Agent Skill fails without a useful message, hands the problem back to Claude and carries no explanation of how it is used, it misses on three counts. A better version would resolve the problem itself, handle errors explicitly and helpfully, and document its purpose and usage, for example "Apply field values to PDF" with `python scripts/fill_form.py input.pdf fields.json output.pdf`. These expectations come from the "Code and scripts" part of Anthropic's checklist for effective Skills.